After a long outage of the cloud service holding its encryption key, a travel-itinerary app's team writes an incident review. One developer proposes noting that any records Anthropic couldn't save at the time will be filled in once things recover.

That note would be wrong. The app's Claude Platform workspace uses a customer-managed key (CMEK), which the customer holds in its own key management service and Anthropic uses to encrypt its data. Enterprise Frontier Safeguards, in beta, is one of the ways to get it. While the key management service is unreachable, records that Anthropic is unable to encrypt aren't kept.

The review should separate two groups. Data stored before the outage is unchanged, and the block on decrypting it lasts until the service can be reached. Records Anthropic couldn't encrypt during the outage should be treated as a gap. Restoring access to the service is the fix.